**`<ORGANIZATION_UUID>` in EFS customer key setup**

`<ORGANIZATION_UUID>` is the placeholder for the organization ID that, together with a user profile ID, ties a customer's encryption key to a platform under Enterprise Frontier Safeguards (EFS) on Claude Platform. Fill it with the ID of the organization that carries your customers' traffic. Your internal organization's ID is the wrong value. The ID appears on the organization settings page of the Claude Console, at `https://platform.claude.com/settings/organization`. Use only the UUID and leave off the `org_` prefix.